`session.usage`, the Claude Managed Agents (beta) event that reports a session's cumulative usage snapshot, is tied to idle transitions and has no periodic schedule. It is emitted in two situations. First, the session sends one immediately before going idle, and this happens for any stop reason. Second, the session sends one when a thread pauses on reaching the session budget, which is the spend cap that can be set on a session.